Figures, an HTML version of the report and Parquet input are three features of a trial forecast that each depend on an optional Python package. Drawing figures calls for matplotlib. Producing the HTML report calls for markdown. Feeding Parquet data to `scripts/add_data.py` calls for pyarrow. All three are listed in `requirements.txt` for clinical-trial-forecast, Anthropic's skill in the anthropics/life-sciences GitHub repository for estimating whether a registered trial meets its goal.